**Short Glossary: The Advisor Tool on the Claude API, for Go Developers**

**Advisor tool.** A beta, Anthropic-defined tool that brings a second model into a Messages request. The Anthropic Go SDK reaches it through `client.Beta.Messages.New`.

**Server-side.** The place where the advisor tool runs. Nothing in the Go program executes it, and the program sends no `tool_result` block back for it, unlike a tool whose work is done by client code.

**Executor.** The request's top-level model, set in the `Model` field of `anthropic.BetaMessageNewParams`. In the SDK's example it is `claude-sonnet-5-6`.

**Advisor.** The model named on the tool itself, in the `Model` field of `anthropic.BetaAdvisorTool20260301Param`. The SDK's example pairs the executor above with `claude-opus-5-6` in this role.

**Valid pair.** A combination in which the advisor is >= the executor. The rule is directional: it constrains the model on the tool relative to the top-level model.

**400.** The status that the API returns when the two models form an invalid pair.

The terms map onto one call as follows, with a sample user message filled in:

```go
response, err := client.Beta.Messages.New(ctx, anthropic.BetaMessageNewParams{
    Model:     "claude-sonnet-5-6", // executor
    MaxTokens: 4096,
    Tools: []anthropic.BetaToolUnionParam{
        {OfAdvisorTool20260301: &anthropic.BetaAdvisorTool20260301Param{
            Model: "claude-opus-5-6", // advisor
        }},
    },
    Messages: []anthropic.BetaMessageParam{
        anthropic.NewBetaUserMessage(anthropic.NewBetaTextBlock("Plan the steps for splitting this service in two")),
    },
    Betas: []anthropic.AnthropicBeta{anthropic.AnthropicBetaAdvisorTool2026_03_01},
})
if err != nil {
    log.Fatal(err)
}
```

Reading from the outside in, the first `Model` belongs to the request and the second to the tool. The tool entry holds only the advisor's name and no Go function, which matches its server-side execution, and the constant in `Betas` turns the feature on for this request.